**JoinParam for a Zoom meeting bot**

`JoinParam` is the Zoom Meeting SDK structure that the Zoom plugin's meeting-bots guide fills in to join a meeting as a bot. The user type is `SDK_UT_WITHOUT_LOGIN`, and the `JoinParam4WithoutLogin` fields carry the meeting number, display name and password. Video is off and audio is on. A ZAK or OBF token is also set before `Join`, depending on the meeting type; those lines are omitted here.

```cpp
JoinParam joinParam;
joinParam.userType = SDK_UT_WITHOUT_LOGIN;
JoinParam4WithoutLogin& param = joinParam.param.withoutloginuserJoin;
param.meetingNumber = meetingNumber;
param.userName = "My Transcription Bot";  // Display name
param.psw = password;
param.isVideoOff = true;   // Bots typically don't need video
param.isAudioOff = false;  // Need audio for transcription

err = m_meetingService->Join(joinParam);
```